**One of our services pretty-prints JSON and another minifies it. Both send turns of the same Claude conversation. Must I standardize the serializer so thinking blocks keep passing?**

No standardizing is needed for that. On models with preserved thinking, such as Claude Fable 5.2, the Claude API's prefix check compares each thinking block's prefix (`system`, `tools`, and earlier messages) as parsed JSON. The text that carried it isn't compared. These two messages are identical to the check:

```json
{"role":"user","content":"Hi"}
```

```json
{
  "content": "Hi",
  "role": "user"
}
```

Indentation and key order both disappear at parsing. What survives parsing still matters: if either service alters the wording of a message, or inserts, moves, or deletes an earlier message, the thinking after that point fails the check.